**Q: New to the Python Agent SDK here. When Claude puts a plan in front of the user for sign-off, which tool is that, and can I tell whether a subagent sent it or whether it got saved somewhere?**

That's the `ExitPlanMode` tool. Its only input is `plan`, typed `str | None` and optional, which is the plan to show the user for approval. The output answers both of your questions. `isAgent` is True when a subagent made the call, and `filePath` appears when the plan was written to a file. You also get `plan`, the plan that was presented to the user, and an optional `hasTaskTool` flag that reports whether the Agent tool is available in the current context. Treat `filePath` and `hasTaskTool` as possibly missing.